A ticketing startup is writing deployment configs for its seat-request sorter, one file per hosting environment. The engineer filling in the model field wonders whether a single string can go in every file.

For Claude Haiku 5.5, one string covers most platforms, and Amazon Bedrock needs its own two forms:

| Where the request goes | Model ID |
| :-- | :-- |
| Amazon Bedrock | `anthropic.claude-haiku-5-5` |
| Amazon Bedrock (bedrock-runtime) | `global.anthropic.claude-haiku-5-5` |
| Claude API, Claude Platform on AWS, Microsoft Foundry | `claude-haiku-5-5` |
| Claude Models on Google Cloud (Google managed or Anthropic managed) | `claude-haiku-5-5` |

The easy mistake is treating everything with AWS in its name alike. Claude Platform on AWS takes the unprefixed `claude-haiku-5-5`, while the prefixed IDs belong to the two Amazon Bedrock entries. A default of `claude-haiku-5-5` with two Bedrock overrides covers every file.